A public library's catalogue assistant, built on Claude, lives in a large repository that three teams have touched. The developer assigned to raise its answer quality has already sketched a fresh script to run test questions and log the outcomes.

Writing that script should wait. The `/claude-api hillclimb` flow, an iterative cycle of running an eval, reading failures and changing the app, searches the codebase before building anything new. It looks for an existing runner or wrapper for the eval that already persists what each case needs: the full transcript, `model`, `usage` and the grades.

If one of the earlier teams left such a wrapper, reusing it is preferred. The developer then records its command and where it writes per-case results, and confirms that it works with one run or a recent results file.